# Onboarding memo: request settings to watch in our programmatic tool calling service

Welcome to the team. Our service sends Claude API requests to `claude-opus-5-6` with programmatic tool calling, which lets Claude call our tools from code inside a code execution container. It depends on the code execution tool at `code_execution_20260120` or a later version. Each tool's `allowed_callers` list says who may call it: `"direct"` for Claude itself, or a code execution version for Claude's code.

Three habits from ordinary tool use do not carry over.

1. **Strict schemas.** Structured outputs let a tool declare `strict: true`. Such tools are not supported with programmatic calling, so a tool meant for Claude's code must not set it.
2. **Serial calls.** `disable_parallel_tool_use: true` is also unsupported with programmatic calling.
3. **Forcing a tool.** `tool_choice` has no way to force a programmatic call to a specific tool. If it names a tool whose `allowed_callers` omits `"direct"`, the API rejects the request with HTTP 400 and an `invalid_request_error`. You can fix that by adding `"direct"` to the tool's list, or by taking the tool out of `tool_choice` and letting Claude call it from code.

This definition is callable only from code, so `tool_choice` must not name it:

```json
{
  "name": "query_database",
  "description": "Execute a SQL query against the sales database.",
  "input_schema": {
    "type": "object",
    "properties": { "sql": { "type": "string" } },
    "required": ["sql"]
  },
  "allowed_callers": ["code_execution_20260120"]
}
```

When you write error handling, look in two places. The `tool_choice` mistake comes back as an HTTP error response. The other common error, `invalid_tool_input`, means that the code execution tool received invalid parameters, and it sits inside the response as the `error_code` of a `code_execution_tool_result` error block. A check on the HTTP status covers the first error, and finding the second requires reading the content blocks.